**What does a bare-bones beta request to Claude look like in C#?**

*I've got regular requests working nicely and now want to try a beta feature. Could someone show a template, including where the flag goes?*

Start from this with the Anthropic C# SDK, replacing `<beta-flag>` with the flag that your feature requires and `...` with your prompt:

```csharp
using System;
using Anthropic;
using Anthropic.Models.Beta.Messages;

AnthropicClient client = new();

var response = await client.Beta.Messages.Create(new MessageCreateParams
{
    Model = "claude-opus-5-6",
    MaxTokens = 4096,
    Betas = ["<beta-flag>"],
    Messages = [ new BetaUserMessageParam { Content = "..." } ],
});

Console.WriteLine(response);
```

The flag goes in `Betas`, which lists the beta flags for the request. User messages are `BetaUserMessageParam` here rather than the `UserMessageParam` of non-beta code. The import is `Anthropic.Models.Beta.Messages`, and the call is `client.Beta.Messages.Create`.